An Anthropic-managed cloud environment is the usual home of a remote session, but two exceptions exist. A project's conversation and its threads in the new projects experience are returned regardless of where they run. Claude Tag sessions are returned even when a self-hosted runner pool runs them. The Compliance API remote session endpoints, for Claude Enterprise organizations only, mark these with the `product_surface` values `claude_projects` and `claude_tag` respectively. Coverage of both products is in beta.